The phrase "consistent with our brand guidelines" in a Claude Cowork prompt directs Claude to the brand guidelines file in the working folder, the folder on the user's computer that Claude has been given access to. With that file as its reference, for example brand-guidelines-2026.pdf, Claude returns headlines and copy that sound like the brand rather than like a template.